After rewriting every stale sentence in the instructions for her HVAC troubleshooting assistant, a developer ticks "cleanup" off her cost-cutting list. The code that sends requests to the Claude API still has the settings it shipped with for an older model.

She has done half the step. The audit in an eval-driven Claude cost-reduction search has two parts:

1. Audit the prompt, using the `prompt-audit` procedure, to find dated content.
2. Check the request parameters against the current API surface.

The second part matters because legacy parameters corrupt later comparisons just as dated wording does. In one measured migration, a dated budget-tokens thinking configuration was rejected on every current Claude model, while a form that still ran inflated cost without any error. Both parts come before any model or effort measurement she intends to keep, and the audit is cheap and runs once.